**We already page on-call for every tunnel event from the Compliance API. Surely that's all the monitoring our Claude Enterprise MCP tunnel needs?**

Alerts alone aren't enough. Add a direct check of the tunnel's certificate authorities (CAs), and run it once after setup and then on a schedule. First, print the CA fingerprint of each install of the tunnel, which gives you the list of CAs in use. Then open the tunnel's page in **Organization settings > Tunnels** and compare those fingerprints with the entries under **Certificates**. An alert reports that a change happened, while this comparison shows whether each CA listed on the tunnel matches one of your installs. A listed CA that nobody can account for needs follow-up with an Owner.